Matching a Claude Enterprise member list against accepted invitations may leave some people unaccounted for, and that need not be an error. Accepting an invite is just one path to membership. In an organization that has set it up, a person can also join through single sign-on, so a member returned by the Admin API may have arrived either way.